Tomás, a backend developer at a small publishing house, is writing a script that will send book blurbs to Claude and ask for shorter versions. The outline of the script is finished, but he has left a blank where the credential should go, and he doesn't know where that value comes from.

What he is missing is an API key for the Claude API, and API keys are created in the Claude Console. The Console is the account-based home for organizations building with the Claude API. If the publishing house has no Claude Console account yet, it creates one; Tomás then creates the API key there to fill the blank in his script. Because the key is for API access, the publisher's use falls under Anthropic's Commercial Terms of Service.